**I'm new to Asana and keep seeing "Asana AI" mentioned. What is it supposed to let a customer do, in broad terms?**

Anthropic's customer story on Asana lists three things that customers can do with Asana AI, the Claude-powered offering in Asana's work management platform. First, they can get AI-driven insights across teams and tools so that they focus on the work that matters most. Second, they can automate tasks and orchestrate complex workflows at scale. Third, they can use AI that adjusts to their company's changing needs and goals. Those three points, covering insight, automation and adaptation, are the story's own summary of the offering.